Claude in Amazon Bedrock combines two properties. First, it runs on AWS-managed infrastructure with zero operator access, meaning that Anthropic personnel have no access to the inference infrastructure. Second, it uses the same Messages API shape as the Claude API, served on the `bedrock-mantle` endpoint. Together these let developers build sensitive applications entirely inside the AWS security boundary while writing requests in the Messages format that they use with the Claude API.